**Drawing the train slice**

The train slice, the eval cases whose transcripts an analyzer reads while hill-climbing (iteratively improving) a Claude-powered app, is drawn at random and stratified by `tags[0]`, the first tag on each case. Baseline score plays no part in the draw. To show a pattern, train needs somewhere from a handful to a couple dozen failures, and it gets them by being large enough rather than through hand-picked worst cases. Inside the slice, the analyzer is still free to concentrate on the failures.